`client.messages.stream(...)` in the Claude API Python SDK (latest version) raises ordinary request errors when the request fails before its stream has started. These are the errors that a non-streaming `client.messages.create(...)` call raises. A branch for an error code (`anthropic.EnforcedSpendLimitReachedError`), a branch for an HTTP status (`anthropic.RateLimitError`) and a branch for a connection failure (`anthropic.APIConnectionError`) all work normally at that stage. The other Claude API SDKs follow the same rule with their own type names.